**I put the cost number in my Claude Code status bar. That's the exact amount for the session, right? And what unit is it in?**

It's in US dollars, but it isn't an exact amount. The `cost.total_cost_usd` field, which Claude Code includes in the JSON it sends to your status line script on stdin, is an estimate of the session's cost. Read it as an approximate figure. Since the value is already in dollars, no conversion is needed before display, and the example status line scripts just format it as currency with two decimals. In Python:

```python
import json, sys

data = json.load(sys.stdin)
cost = data.get('cost', {}).get('total_cost_usd', 0) or 0
print(f"${cost:.2f}")
```